Dana maintains an internal coding assistant on the Claude Agent SDK for Python, running in auto permission mode. Now and then the agent's tool calls are refused for no reason her team can see, and a developer is sitting right there, happy to approve them by hand.

In auto permission mode, some tool calls need a safety check, and when the CLI cannot reach that check those calls are refused. Version 0.2.194 of the SDK added the `ask_when_auto_mode_cannot_check` option for this case. It is off by default. Once it is on, the affected calls go to the `can_use_tool` permission callback instead of being refused, and `context.auto_mode_unchecked` is set to `True`. Dana turns the option on, and in her `can_use_tool` callback she reads `context.auto_mode_unchecked`; when it is `True`, she shows the call to the developer and lets that person decide.